**The subagent spawn cap in Claude Code and its removal**

The per-session subagent spawn cap was a limit in Claude Code that allowed 200 subagent spawns in one session. Claude Code 2.1.224 removed it. As a result, a long-running session no longer refuses to start new agents on account of that total. The removal did not lift every restriction on subagents: the concurrency limit and the depth limit still apply.